A school librarian helping teachers with reading units wants to know which organizer suits which kind of reading work. The English language arts reference of Anthropic's `k12-lesson-differentiation` skill pairs each literacy task with a primary scaffold for below-level students, chosen by task and not by grade level:

| Literacy task | Primary scaffold |
|---|---|
| Reading comprehension (narrative) | Story map: character / problem / event sequence / resolution |
| Reading comprehension (informational) | Main idea + evidence organizer |
| Text analysis (author's craft, structure) | Annotation guide + "The author does ______ to ______" frame |
| Compare/contrast (texts or characters) | T-chart or Venn with labeled categories |
| Vocabulary in context | Word map: definition / example / non-example / sentence |

The skill lists pre-filled organizers that leave only a blank for the final answer as a failure.